**Q: With `initialize` gone in stateless MCP, where do discovery and capabilities go?**

They are split up. The old Model Context Protocol initialization handshake mixed protocol negotiation and capability discovery into one complex interaction. SEP-2575, "Make MCP Stateless" (created 2025-06-18, status Final), unbundles it into discrete RPCs that each serve one purpose:

- **Discovery** is handled exclusively by `server/discover`.
- **Capabilities** are handled per request, through the `_meta` metadata field or the `subscriptions/listen` RPC.

A client that wants to learn about a server therefore calls `server/discover`, and capability information travels with requests instead of being fixed once at connection time. Protocol changes made after the SEP was finalized appear in the current MCP specification, not in the SEP.